**Briefing: changing risk posture in the privacy-legal plugin**

*The setting.* The practice profile used by the privacy-legal plugin, part of Anthropic's GitHub repository anthropics/claude-for-legal, includes a risk posture with three possible values: conservative, middle and aggressive. The choice bears on processor obligations, cross-border transfers and retention.

*How to change it.* A team does not need to go back through the cold-start interview, the plugin's initial setup, or edit YAML by hand. The `customize` skill changes a single item in the profile. It is invoked as `/privacy-legal:customize` and accepts either the name of a section or a plain description of what should change.

*What a move to conservative means.* The skill supplies sample wording for Claude to explain a shift from middle to conservative: "I'll flag more activities for PIA escalation, recommend stricter SCC clauses, and be more conservative on retention." A PIA is a privacy impact assessment, and SCCs are standard contractual clauses.

*What gets checked along the way.* When a requested change would leave the profile internally inconsistent, the skill tells Claude to point out the tension. One case it names involves SCCs directly: a profile that states "no EU nexus" while SCCs remain in the default template. The other is a profile marked "processor only" in which controller playbook positions are still active. For these conflicts the instruction is to flag the mismatch to the user.